**Following a group member across Compliance API records**

A group member record in the Compliance API, which covers Claude Enterprise directory data, includes `user_id`, `email`, `created_at` and `updated_at`. The `user_id` is the field that connects a group to the rest of the data.

*Where can the ID be used as input?* It is the ordinary `user_...` identifier. The Activity Feed, the chat list and the remote session list all accept it, so a group's roster can feed those queries directly.

*How does it match session objects?* On local sessions, compare it with `user.id`. Remote sessions owned by a user work the same way. Remote sessions owned by an agent differ: a human's ID appears in `started_by_user.id`, and only when one was recorded. A join that checks `user.id` alone would miss the human linked to an agent-owned remote session.

| Session kind | Field to compare with `user_id` |
| --- | --- |
| Local | `user.id` |
| Remote, user-owned | `user.id` |
| Remote, agent-owned | `started_by_user.id`, if recorded |

*How does a report show the person's name?* Look up the ID in the organization users list, which supplies the full name.

*Where does access history come from?* For role-based access control (RBAC), List Compliance Role Permissions shows what a role is granted at present. Earlier assignments and permission changes are audited in the Activity Feed through RBAC activity types, among them `rbac_role_assigned` and `rbac_role_permission_added`.